**What to log about the environment after a Skills call**

*I'm adding structured logs around our Agent Skills requests. I'd like each line to record which execution environment handled the call and when it expires. Is that an extra API lookup?*

Both values arrive with the Claude Messages API response itself. Agent Skills run in a code execution container, and the response includes a `container` object describing it. That object's `id` identifies the container, and its `expires_at` field is the expiry timestamp.

The `id` is useful beyond logging. In the Python SDK it is `response.container.id`, and sending it as the `id` inside a later request's `container` parameter, next to `skills`, reuses that container across messages.